**Is Enterprise Frontier Safeguards per request or per workspace? Do I need my own encryption key?**

Per workspace, and the key is optional. Once a workspace has Enterprise Frontier Safeguards (EFS) on, it applies to every Claude request in that workspace. EFS sends encrypted copies of prompts and responses to a bucket that you or your customer holds.

A customer-managed key, if you use one, encrypts that workspace's data. For companies offering EFS to their own customers (in beta), the workspace scope shapes routing: customers who aren't eligible for EFS have their requests sent through a separate workspace where EFS is off.